Across a university research group, some people run older versions of Claude Code than others. The administrator of the group's plugin marketplace wants to add suggestion rules to a few plugins, and she is considering a second, stripped-down copy of the marketplace so that older installs don't choke on fields they have never seen.

For `relevance` fields, that copy is unnecessary. Claude Code ignores unknown fields under `relevance` and `relevance.signals` at load time, so an older client still loads a marketplace whose `marketplace.json` uses relevance fields it doesn't recognize.

The tolerance covers unknown fields only. A field that the client does recognize, but whose value exceeds its limit, invalidates the whole plugin entry, and users can't install that plugin from the marketplace until it is fixed. She can check the limits with `claude plugin validate` before publishing.